**`fallback_credit_token` and `fallback_has_prefill_claim`**

`fallback_credit_token` and `fallback_has_prefill_claim` are two fields that can appear in the `stop_details` object of a Claude API refusal, meaning a 200 response with `stop_reason: "refusal"`. They are present when one of the fallback credit betas is in use. They sit alongside `category` and `explanation`, the fields that describe the refusal itself, and they depend on a beta where those two don't.